**Q: My terminal is only 120 columns wide. That means I can't use the progress pane in the code-modernization plugin at all, right?**

A: No, you can still use it. In the code-modernization plugin for Claude Code, the 144-column minimum only governs whether the live progress pane opens by itself. On a narrower terminal the pane is held back, and a one-row bar appears above the prompt instead. That bar says where the workspace stands and holds a **show pane** button. Pressing the button seats the pane at any terminal width, 120 columns included. The same bar appears whenever the pane is off screen because you hid it. All of this assumes Claude Code's early-access function hooks are turned on, since the pane never loads without them.